Start the sandbox process as root and the agent's tools run with root's permissions too, since they have whatever your process has. No check from Anthropic catches this, as your image goes uninspected and unverified. When building a self-hosted sandbox for Claude Managed Agents (beta), choose a non-root, least-privilege user, make the root filesystem read-only, and remove unneeded Linux capabilities. Together these practices address image quality, runtime hardening and tool-execution blast radius.